One stream can hold output from several models when the Claude API retries a refusal, and each model's output is capped separately, so the sum may pass any single `max_tokens`. All of those models run on the `service_tier` that the request set. Resuming adds a condition: a Resumable Messages request that continues after the server timeout or after `max_tokens` gets no retry, while in other cases the new model restarts the interrupted text. These rules cover `fallbacks` in the server-side fallback beta.